**Q: I ask Claude Cowork for the same kind of summary over and over. Do I have to start it by hand every time?**

No. Claude Cowork runs recurring work with scheduled tasks, so a job that repeats can be set up as a scheduled task instead of being started manually on each occasion. Cowork is Claude working directly with your files, folders, and apps, and a repeating summary is an example of the recurring work that scheduled tasks are for. Since Cowork acts on your behalf, keep the habit of reviewing the outputs it produces. The Claude Academy course "Introduction to Claude Cowork" teaches how to run recurring work this way.